Mariko advises small manufacturers on expansion. Before each client meeting she needs background on a market: who the companies are, how their numbers compare, and which young firms are entering. She would like that material inside the AI tool where she already drafts her notes.

Speeda, a connector listed in Claude's marketplace at claude.com/marketplace/plugins/speeda, is meant for this. The connector brings Speeda's business intelligence on companies, industries and markets directly into AI apps and tools. Its listing names four kinds of content: standardized company financials, industry reports, expert insights and startup data. For Mariko, the financials cover the comparison, the industry reports and expert insights cover the market background, and the startup data covers the newcomers. To set it up, she opens the Speeda listing and selects "Add to Claude", which opens in a new tab.